**Is `interleaved-thinking-2025-05-14` still needed?**

The `interleaved-thinking-2025-05-14` beta header isn't needed on Claude Sonnet 5.6. Adaptive thinking on that model runs between tool calls automatically, so the request doesn't have to ask for it with a header. Developers who are moving Messages API code to Claude Sonnet 5.6 from Claude Sonnet 4.5, Claude Sonnet 4 or Claude Haiku 4.5 should look for this header in their requests and remove it.